An offline review job is an optional check for Claude Managed Agents (beta) that you run apart from the sessions under review. It has Claude read each session's events once they are written, since long sessions contain too many for a person to read. The output flags behavior that went beyond what you granted the agent. For simply seeing what an agent did in a session, open the Claude Console session viewer.